### Tool runner behavior from `anthropic` 1.1.0

`anthropic` 1.1.0 and later releases of the Python package for the Claude API have a beta tool runner that resumes `pause_turn` itself. That stop reason marks a turn in which a server-side tool hit its iteration limit. The automatic resumption applies from 1.1.0 onward, and earlier releases are not covered by it. A truncated text answer gets simple treatment in the runner: it is the final message.